**`bedrock.DefaultVersion` and `vertex.DefaultVersion`: removed from the Go SDK**

`bedrock.DefaultVersion` is absent from the Anthropic Go SDK release that uses Claude API version `2026-10-21`, and so is `vertex.DefaultVersion`. Any Go code that names either identifier has to drop the reference as part of the upgrade. That release also sets a toolchain requirement, which is Go 1.25 or later.